Smooth UX is a plugin listed in the Claude marketplace and made by Thinh Le. Its stated aim is to make a web app feel responsive, and it is meant for front ends built with React and Next.js. The listing offers it through an "Add to Claude" button, and the plugin ships a single skill called smooth-ux.